One throttle guards every Compliance API call in a translation agency's sync service, and it is tuned to the API's shared rate limit. The developer now adds a worker that downloads transcripts of Cowork sessions started on the web, and she assumes the existing throttle covers it.

It covers only one of two limits. The remote session endpoints, which serve sessions that run in the cloud, count against the shared Compliance API rate limit and also against a second request budget specific to them. This holds for both `GET /v1/compliance/apps/sessions/remote` and `GET /v1/compliance/apps/sessions/remote/{session_id}/messages`.

The worker therefore needs its own pacing in addition to the common throttle, and it must handle 429 Too Many Requests. Its calls also use up shared capacity that the service's other jobs rely on. These endpoints require Claude Enterprise and the `read:compliance_user_data` scope.